**Steering Claude away from pushing on `main`**

Protecting the branch on the Git host is how to stop everyone from pushing to `main`. As a reminder for Claude alone, a Claude Code mod can look for `git push` in the command text, read the current branch, and deny the call on `main` even if a permission rule allows pushes; all remaining calls keep their usual decision. The JavaScript hook handles `tool.check`:

```javascript
on('tool.check', { tool: ['Bash', 'Monitor'] }, async ($, e, next) => {
  const decided = await next(e)
  if (!e.input.command?.includes('git push')) return decided
  const branch = await $.process.run(['git', 'branch', '--show-current'])
  if (branch.stdout.trim() !== 'main') return decided
  return { decision: 'deny', reason: 'Push from a branch other than main' }
})
```